A math interventionist asks what the easier and harder versions of a lesson are anchored to. She wants to be sure struggling students get the real prerequisite and advanced students get the real next step.

Anthropic's `k12-lesson-differentiation` skill, which splits a lesson into Below, At and Above tiers, grounds both ends in the Learning Commons Knowledge Graph when it is connected. Using the resolved standard's identifier, Claude makes two calls:

```
find_standards_progression_from_standard(caseIdentifierUUID, direction="backward")
find_standards_progression_from_standard(caseIdentifierUUID, direction="forward")
```

The backward call supplies the single primary prerequisite standard, which grounds the Below tier. The forward call supplies the single primary forward standard, which grounds the Above tier. Both are extracted verbatim. The skill's math sequence states that omitting either one is a critical failure.